After moving a fitness app's refactoring assistant from Claude Sonnet 4.6 to Claude Sonnet 5, a developer sees tokens per task climb on her usage chart. She considers rolling back to save money.

Token count is only one part of the bill; the price per token is the other. In Anthropic's upgrade measurements on its 478-problem subset of SWE-bench Pro, a coding benchmark, with models at their shipped defaults, Claude Sonnet 5 used more tokens per task than Claude Sonnet 4.6 and still saved money. Sonnet 5's lower per-token price more than offset the extra tokens.

A rising token chart is therefore what that benchmark would lead her to expect, and it does not show that spend went up. She should price each model's usage at its own rates, divide by the refactoring tasks completed, and decide on the rollback from that figure.